**Q: When I type `!` and a command in Claude Code's input box, which shell runs it? Can I pick?**

The `defaultShell` setting decides. Commands typed with the `!` prefix are run directly by Claude Code and added to the session, and `defaultShell` sends them to either `"bash"` or `"powershell"`. If you leave it alone, the default is `"bash"`, except on Windows when Bash isn't available, where the default is `"powershell"`.

The key works in any settings file, whether user, project, local, or managed:

```json
{
  "defaultShell": "powershell"
}
```

The `"powershell"` value works only while Claude Code's PowerShell tool is on, which you enable by setting `CLAUDE_CODE_USE_POWERSHELL_TOOL=1`.